Tenant administrators in Claude for Government, the short list of people who manage an agency's overall deployment, control how a billing account's resources are distributed. A billing account holds the agency's credits and seats. Tenant administrators divide each account's seat pool among the organizations that the account funds. They can also set per-organization spend caps, which control how much any one organization draws from a shared balance.